# Decision guide for administrators: controlling plugins in Claude Code

An organization has controls in two places: on claude.ai, and in Claude Code managed settings, the policy that administrators apply to their users. Plugins turned on through claude.ai reach Claude Code as synced plugins named `<name>@synced`.

**Every member must have a certain claude.ai plugin.** Mark it as required on claude.ai. It then loads in Claude Code even for someone who disabled it earlier. `claude plugin list` shows `required by your org` beside it, and `claude plugin disable` declines with `Plugin "<name>@synced" is required by your organization and can't be disabled here. Contact your admin to change it.`

**A specific plugin id must be on, or must be blocked, for everyone under a policy.** Use an `enabledPlugins` entry in managed settings. A value of `true` force-enables the plugin and `false` blocks it. No user, project, local, `--settings`, or `--add-dir` entry overrides either value.

**No synced plugin should load in terminal sessions.** Set `syncClaudeAiPlugins` to `false` in managed settings; individuals can set the same key in their user settings. Claude Code ceases downloading, and on its next start it relocates previously synced plugins to `~/.claude/plugins/.trash/` and stops loading them.

**Syncing should end from the claude.ai side.** Turning off the organization's **Plugins and skills** setting on claude.ai also stops plugins from syncing.

**A plugin should stay off in cloud Cowork.** Don't rely on `defaultEnabled: false`. In a cloud Cowork session started from a claude.ai chat, Claude Code ignores that value when loading a synced plugin. A member keeps the plugin off there by turning it off for their account on claude.ai, unless the organization requires it.